**Why a strict tool's input might not fit its schema**

Three situations explain tool input that fails schema validation even though the tool was marked strict. The response may have stopped at the `max_tokens` limit, Claude may have refused, or a string defined by `enum` or `const` may have been returned with its capitalization changed. As of October 2026, these are the known cases where strict tool use, the Messages API feature enabled by `strict: true`, doesn't guarantee input matching the `input_schema`.